**Q: With `ICustomizedVideoContainer` on the Zoom Meeting SDK for Windows, does the SDK paint straight onto my top-level window using GDI?**

No. In this SDK-rendered approach, as described by the Meeting SDK (Windows) skill of the partner-built Zoom plugin in anthropics/knowledge-work-plugins, the SDK creates a child HWND (a child window handle) inside your Win32 window and renders video into that child through D3D11, that is, Direct3D 11. Your part is to call `SetPos(RECT)` to place each video element. The flow looks like this:

```
Your Win32 Window
  -> SDK creates child HWND inside it
    -> SDK renders video via D3D11 into child HWND
      -> You call SetPos(RECT) to position video elements
```